**Fallback model chains during compaction**

Claude Code's fallback model chain, set with `--fallback-model` or `fallbackModel`, also covers compaction, the step that summarizes the conversation. One restriction applies there: Claude Code won't fall back to a model whose context window is smaller than the primary model's, because summarizing on that model would cut off part of the conversation first. If every fallback is smaller, compaction shows the original error and the user can retry.